**Q: One of our instruments gives us nothing but PDF reports. I'm new to this, so what would instrument-data-to-allotrope do with those?**

PDF-only files go through Tier 3 of the parsing strategy in the instrument-data-to-allotrope skill, which is part of the bio-research plugin in Anthropic's knowledge-work-plugins repository. The skill first extracts the tables with the pdfplumber library, then applies Tier 2 parsing to them.

Tier 2 is the skill's flexible fallback parser, so its limits carry over to your PDFs. It yields a simplified Allotrope Simple Model (ASM) structure, does not generate a `calculated-data-aggregate-document` for derived values, and does not include full traceability.